Does a Claude Haiku 5.5 worker start using Claude Opus 5.6 (`claude-opus-5-6`), or its prompt, once an Opus coordinator delegates to it? It does not. In a Claude Managed Agents (beta) multiagent session the worker keeps its own `model`, `system` prompt and `tools`, and its tokens are billed at Claude Haiku 5.5 rates. That pricing is where the savings from a smaller worker come from. The reason is that a roster entry, the item naming the worker in the coordinator's `predefined_agents` list, is only a reference.